Sofia wants to add an ecosystem test project to the Anthropic SDK for TypeScript repository, and one tool she is considering sets itself up through a script that runs right after installation. She needs to know whether that will work.

It will not. The runner installs in two steps, a frozen install from the lockfile and then the addition of the SDK tarball, and neither step runs dependency lifecycle scripts. It uses `--ignore-scripts` and its equivalents, so a project cannot rely on a `postinstall`.

Tools with prebuilt binaries are not all ruled out, however. Prebuilt binaries that ship as `optionalDependencies` still work, and esbuild, workerd and rolldown are examples. Sofia checks which of the two ways her tool uses before building the project around it.